Quiz questions for a high-school chemistry course come out of a single Claude request, and teachers keep finding ones with two defensible answers. The developer wants weak questions caught, and wants a record of what was wrong with each.

Self-correction on the Claude API suits this. It is the most common form of prompt chaining, which means splitting a task into sequential API calls, and Anthropic describes it for current Claude models, including Claude 4.6 and later. It has three steps:

1. Generate a draft question.
2. Have Claude review the draft against criteria, such as "exactly one correct option" and "matches the lesson's vocabulary."
3. Have Claude refine the question based on that review.

Since each step is a separate API call, the developer can log, evaluate, or branch at any point. Reviews can be stored for teachers, and a draft that passes review can skip refinement.